Whether Claude was told a user's time zone could be decided at two levels in third-party (3P) deployments from Claude Desktop v20.10192.0, dated 2026-12-29. An individual could switch it off under Settings > Privacy, and an administrator could withhold it by setting `locationMetadataEnabled` to `false`. The computer's clock stayed readable to Claude in sessions that ran on the user's own computer.